**The Unified Claude switch (Enterprise Admin Console)**

The **Unified Claude** switch turns Unified Claude, the combined experience for chats and longer tasks in Claude Desktop, on or off. In the Enterprise Admin Console, go to **Organization settings > Desktop 3P > Capabilities**, use the switch under **Allowed surfaces**, and click **Save changes**. The switch sets `desktopHome` to `standard` or `off`. A group's permission policy has its own switch.